**sql-queries: date arithmetic by dialect**

The sql-queries skill in Anthropic's Data Analyst plugin (anthropics/knowledge-work-plugins) shows three styles of date arithmetic. PostgreSQL adds an interval literal. Snowflake and Redshift share `DATEADD` and `DATEDIFF`, which take the unit first. BigQuery has its own functions, and its two difference functions take the end value first and the unit last.

```sql
-- PostgreSQL
date_column + INTERVAL '7 days'

-- Snowflake and Redshift
DATEADD(day, 7, date_column)
DATEDIFF(day, start_date, end_date)

-- BigQuery
DATE_ADD(date_column, INTERVAL 7 DAY)
DATE_SUB(date_column, INTERVAL 1 MONTH)
DATE_DIFF(end_date, start_date, DAY)
TIMESTAMP_DIFF(end_ts, start_ts, HOUR)
```